Suppose a startup begins calling the Claude API and wonders what decides its monthly cost ceiling and its per-minute request and token ceilings. Those values come from the level to which the organization was assigned automatically. The startup can rise to a higher level over time. These levels, which are how the Claude API organizes its limits, are named usage tiers.